The card, the bucket and an optional key can be chosen either while a workspace is created or afterward, depending on what the Claude Console allows. Choosing afterward happens on the Data retention page with a single final save, and that route is closed to organizations with Legacy Zero Data Retention. Either way the bucket goes under both storage settings and the workspace is a new one, never the Default Workspace. Both paths to the beta Enterprise Frontier Safeguards on Claude Models on Google Cloud (Anthropic managed) begin on the Workspaces page, platform.claude.com/settings/workspaces.